One inbox receives both Amara's ordinary messages and her approvals such as "Yes abcde", and her server must tell them apart. In a Claude Code channel (an MCP server pushing events into a session) with permission relay, the TypeScript inbound handler checks the sender first, then the format:

```ts
const PERMISSION_REPLY_RE = /^\s*(y|yes|n|no)\s+([a-km-z]{5})\s*$/i

if (!allowed.has(sender)) return new Response('forbidden', { status: 403 })
const m = PERMISSION_REPLY_RE.exec(body)
if (m) {
  await mcp.notification({
    method: 'notifications/claude/channel/permission',
    params: {
      request_id: m[2].toLowerCase(),
      behavior: m[1].toLowerCase().startsWith('y') ? 'allow' : 'deny',
    },
  })
  return new Response('verdict recorded')
}
await mcp.notification({
  method: 'notifications/claude/channel',
  params: { content: body, meta: { chat_id, path: url.pathname } },
})
```

A match goes to Claude Code as a verdict with the ID lowercased and never reaches Claude. Everything else, including a bare `yes`, is forwarded to Claude as chat. Channels are in research preview, and Team and Enterprise organizations must explicitly enable them.